**Seconds or milliseconds? I want a 30-second `server.shutdown_delay` and a cap of one thousand connections on a self-hosted Claude Managed Agents server.**

You state the unit yourself. A duration is a number followed by a unit, such as `30s`, `5m`, or `1h`. An integer is plain digits only, with no sign, leading zero, or underscore. In the YAML settings file, your two values look like this:

```yaml
server:
  shutdown_delay: 30s
  max_connections: 1000
```

`server.shutdown_delay` has a maximum of `5m`, and `0` for `server.max_connections` means no limit.

Lists are the format that changes with where you set them. Write a YAML list in the settings file, and a comma-separated string when the value goes in an environment variable.